**Cache-write totals and lifetimes in the TypeScript Agent SDK**

For the number of cache-write tokens a model used, the Claude Agent SDK for TypeScript provides `cacheCreationInputTokens` on its `ModelUsage` per-model statistics. That number includes writes with a 5-minute lifetime and writes with a 1-hour lifetime, and it can exceed their sum. To see each lifetime separately, on Agent SDK v0.3.311 or later, read the optional `cacheCreationEphemeral5mInputTokens` and `cacheCreationEphemeral1hInputTokens` fields.

```typescript
function cacheWrites(usage: ModelUsage) {
  return {
    total: usage.cacheCreationInputTokens,
    fiveMinute: usage.cacheCreationEphemeral5mInputTokens,
    oneHour: usage.cacheCreationEphemeral1hInputTokens,
  };
}
```